**Four misconceptions about evaluating a Claude-powered application**

An eval runs a Claude app on a set of inputs and grades each output, so that a team can tell whether a change helped. Each belief below sounds reasonable and leads to a worse eval.

**"One big suite is more efficient than several small ones."** The working rule is one flow, one eval. An app that drafts replies, classifies messages and extracts fields has three flows, and each would get its own eval. Only the one being asked for right now should be built. A unified eval across every flow is a failure mode to avoid.

**"An LLM judge is the default grader for LLM output."** A model acting as judge is handy and gives sensible grades most of the time, yet it can be gamed and may latch onto surface features of a response. If a property can be verified in code, such as a classification matching its expected label, use that programmatic check.

**"An experienced developer can estimate the token count."** Guesses about tokens routinely miss by 3-10×. Any statement of what an eval will cost needs at least one measured run behind it.

**"Copying the prompt into the eval script is equivalent to calling the app."** A rebuilt Claude call drifts away from production behavior, and nothing announces the drift. The eval keeps producing scores, but for the wrong code. The runner, meaning the script that executes each case, must call the application's actual entry point.